**Can an agent in a Managed Agents cloud sandbox typeset LaTeX, trim a video and OCR a French flyer without extra setup?**

The first two are covered; the third runs into a limit. Cloud sandboxes in Claude Managed Agents (beta) include TeX Live (`pdflatex`, `xelatex`, `latexmk`) for typesetting and `ffmpeg` for audio and video. `tesseract` is there for optical character recognition, but the language data it comes with is English, so don't count on French data being pre-installed.

Other document and media tools in the sandbox:

* ImageMagick (`convert`, `identify`) for image manipulation
* `pandoc` for document conversion
* Headless LibreOffice for Office document conversion
* Poppler utilities (`pdftotext`, `pdftoppm`) and `qpdf` for PDF processing

These ship with `cloud` environments; self-hosted sandboxes have what your worker provides.